Custom data retention on the Claude Enterprise plan deletes expired chats and projects at midnight UTC on the scheduled day. As an example, take a 30-day retention period and a conversation whose last message was sent at 3PM UTC on March 1. That conversation is deleted at midnight UTC on March 31, and it cannot be recovered afterward.